**My plugin's data files show up as tiny text stubs on my teammates' machines. What happened?**

Check whether those files are tracked with Git LFS. If your Claude Code plugin marketplace lives in a git repository, Claude Code clones it onto each user's machine when they add it, and it does the same for any git-based plugin the marketplace lists when they install one. That clone skips LFS content entirely. A file tracked by LFS therefore lands as its pointer file instead of the real content, which matches what your teammates see. The fix is on your side as the marketplace operator: move every file the plugin needs out of Git LFS and commit it as a normal file.